Marek administers systems for a group of three related companies. A new controller starts on Monday and needs access in wflow.com like that of an existing colleague, in all three organizations. Marek also wants to check what one older role allows.

The `user-management` skill in the Wflow plugin for Claude manages users and roles in wflow.com via the wflow MCP, and the plugin requires the wflow MCP server. Onboarding can be done manually or by a template user, and it also works across multiple organizations, so Marek can name the existing colleague as the template for the new controller. The skill covers creating, editing and auditing a role, which answers his question about the older one. Delegation is part of `user-management` as well.